**`advisor` as the route for escalating to a model**

`advisor` gives a Claude Managed Agents (beta) session a model that its primary thread, the session-level event stream, can consult mid-turn. It is how you escalate to a more capable model. The setting stands on its own in the `multiagent` block and is not an entry in `predefined_agents`:

```json
{
  "multiagent": {
    "type": "multiagent_20261001",
    "advisor": { "type": "enabled", "model": "<model id>" }
  }
}
```

Only the primary thread can consult it, and consultations are billed at the advisor model's rates. Advisor models are unavailable on Amazon Bedrock.